**Plugins loaded from a local marketplace folder**

A plugin loaded from a local marketplace folder got an extra approval step in Claude Code 2.1.339, dated December 7, 2026. Edits to such a plugin were changed to ask first. The release named two permission modes in which this applies: default mode and accept edits mode.